# Escalation checklist: when a plugin scan belongs with support

Run through this list before contacting support about a plugin version stored through the Claude Platform Plugins API. The content scan is the check reported in the version's `content_scan` object.

**1. Confirm that the version is blocked.** Results of `pass` and `warn` let the version go ahead. Everything else counts as a block, including a scan that still reads `processing` at a time limit you picked yourself, for instance 15 minutes.

**2. Read the scan once more.** The latest result governs. If it differs from the one that started your investigation, act on the new one.

**3. Rule out a temporary gap.** An `errored` status with `reason` `scan_unavailable` can mean that the scan could not run, or only that the result is out of reach right now. Check this before uploading or doing anything else.

**4. Give a slow scan time.** Sending the same files again is the wrong move while the status is `processing`. Look again later.

**5. Escalate if one of these is true, and stop uploading:**

- The scan is still `processing` after your time limit has been reached several times.
- A fresh scan of identical files came back `errored` with the same `reason` as before.
- A replacement version also reads `completed` with `unknown`, and you have no change to make in the files.
- While setting up a release pipeline, you uploaded a new version, it got the same result, and nothing remains to change.

**While you wait.** If the blocked version is a new build in a release pipeline, the plugin is pinned, so members keep the served version, the one they already receive. Later builds can still be uploaded. A later run can skip the upload and recheck the scan with the version ID you kept, until a later build is promoted.